**Test app and test server as a pair**

The test app and the test server work together when a developer tests sign-up with Claude from a connector (beta). The server is a copy of the connector and its authorization server that the listing doesn't use. The app is a separate OAuth app of the same client type as the main one, set up the same way but with the test server's redirect URI. The server receives the test app's client ID, and publishing the test app isn't necessary.